`allow_large` is an option Claude can set on a call to Claude Code's Read tool to go past the default size limits and read a large text file in one call:

```
allow_large: true
```

To get this behavior, ask Claude for the entire file. It applies when the context window has room for the content, and it requires Claude Code v2.1.296 or later.